Ingrid's MCP server for a surveying company pulls each reference file from a slow archive system on demand. A single file takes about two seconds, which seemed fine, and her instruction folder for Claude has 40 of them.

Her folder is a skill served with the MCP Skills extension, and her server is a directory connector, so Anthropic scans it. Scanning also covers custom connectors in Enterprise organizations that have security scanning turned on. The scan fetches the files listed for the skill, and the server must return all of them in less than 55 seconds in total.

The limit covers the whole set, so 40 files at two seconds each add up to about 80 seconds. Ingrid speeds up how her server delivers the files and times the full fetch herself. Claude Code skips this limit for servers added with `claude mcp add`, so a local test wouldn't flag it.